`pg_stat_activity` lists the PostgreSQL connections to close when a rename fails during a Kubernetes restore of self-hosted Claude Managed Agents. The swap runs these statements:

```sql
ALTER DATABASE <database> RENAME TO <database>_upgraded;
ALTER DATABASE <database>_restored RENAME TO <database>;
```

Either one can fail if its database is in use. Close the connections that appear in the list, such as those held by a connection pooler, and then rerun each statement that failed.